**Q: TypeScript user here. I want to branch on `schema_enforcement_failed`, but `client.messages.parse()` just throws `AnthropicError`. How do I see the stop reason?**

The thrown error won't tell you. When a Claude response stops with `schema_enforcement_failed` (on models later than Claude 5.5) and the JSON is cut short, `client.messages.parse()` raises `AnthropicError` in TypeScript and `pydantic.ValidationError` in Python. A stream helper with an output format does the same. The error doesn't name the stop reason.

You have two options. Catch the error and treat the result as unusable, or skip the helper: call `client.messages.create()`, inspect the stop reason yourself, and parse only if it's `end_turn`. The second option suits you, since you want to branch on the exact reason.